At least 80 percent and at least 90 percent are the two suggested accuracy floors for difficult conditions in Claude-based support ticket routing. The lower number is for difficult content, meaning a test set made up of unusual or complex tickets. The higher number is for sparse input, where Claude sees nothing but a title and a brief description, and it matters in situations where keeping token count down is crucial. The 80 percent target belongs to edge case handling, and the 90 percent target belongs to prompt efficiency.